Someone writing test cases for the Text-to-SQL with Claude evaluation in Anthropic's claude-cookbooks repository can pick from ready-made test types or define custom ones, and can choose among various formats for the results. The cookbook's evaluation README attributes both capabilities to Promptfoo, the tool whose `promptfooconfig.yaml` file holds the Tests and Output sections where test cases and result format are specified.